**Q: When Claude Enterprise accepts our AWS KMS key, does all our older data move under it too? And how do I know it was accepted?**

Older data doesn't move. On Claude Enterprise, a customer-managed encryption key (CMEK) protects data written from the time it's added onward.

As for confirmation, clicking **Add** starts a check that can run for up to 30 seconds. Success shows **Encryption key configured.**, and you click **Done**. Failure shows **The encryption key couldn't be added.**, in which case you find the cause and retry.

Adding the key is permanent and applies to the whole organization. It also turns off or changes some features for every user, so let people know what's different.